A legal operations manager opens the file where his team tracks trademarks and patents, and he wants to find out whether the data came from their docketing vendor or was typed in by hand. The file is `portfolio.yaml`, the register kept by the `/ip-legal:portfolio` skill in the IP Counsel plugin of Anthropic's claude-for-legal repository. It has three top-level blocks: `metadata`, `custom_rules` and `assets`.

His answer is in the first block:

```yaml
metadata:
  company: "[Company Name]"
  generated: "[date]"
  last_updated: "[date]"
  last_audit: "[date or null]"
  source_system: "[Anaqua / CPA Global / manual / none]"

custom_rules:   # non-built-in jurisdictions captured manually
  []
```

The `source_system` field names where the data originates. The `custom_rules` block holds manually captured rules for jurisdictions that the skill doesn't have built in, and `assets` lists the individual trademarks, patents and other holdings.